A Claude Code self-hosted runner behind the self-hosted Agent Proxy (public beta) is allowed one outbound path: the proxy, which carries the runner's Anthropic API calls. The runner egress rule defines the exceptions and when to limit egress. For the runner's user or pod, block the internet, internal hosts, DNS, and cloud metadata. Block the Anthropic API as well, except for runners that register directly or during a proxy rollback.